While wiring Claude into a meeting-notes product, a backend developer starts designing an identifier scheme so Anthropic can recognize each customer: company name, a dash, then the account number. He also wonders how often he has to register it.

He doesn't need to design the identifier. On Claude Platform, a user profile lets Anthropic tell one end customer's requests apart from others, and Anthropic issues its ID. The steps are:

1. Call `POST /v1/user_profiles` once for each end customer.
2. Read the user profile in the response, which includes its `uprof_` ID.
3. Send that ID on every Claude API request made for that end customer.

The ID is opaque. It holds none of the details he provides, so an optional name or metadata added to the profile doesn't appear in it.